A `message` object is the JSON that the Claude Messages API returns on success. It holds an `id`, a `type`, a `role`, an array of `content` blocks, three stop-related fields and token counts under `usage`. Anthropic's example shows a natural completion, with `stop_reason` set to `"end_turn"` and the other two stop fields `null`:

```json
{
  "id": "msg_01234",
  "type": "message",
  "role": "assistant",
  "content": [
    {"type": "text", "text": "Here's the answer to your question..."}
  ],
  "stop_reason": "end_turn",
  "stop_sequence": null,
  "stop_details": null,
  "usage": {"input_tokens": 100, "output_tokens": 50}
}
```